**Letting the API place the cache marker**

Ingrid works on a coding assistant whose requests grow with each turn. She wrote a loop that walks backward through the content blocks to find the final one that can be cached and tags it by hand. The loop needs fixing whenever the request's structure changes.

The Claude API's top-level `cache_control` parameter does that job. Set at the top level of the request body rather than on an individual block, it automatically applies a cache_control marker to the last cacheable block in the request. In the beta API, the parameter is optional and takes a `BetaCacheControlEphemeral` value or null.

The beta `POST /v1/messages/count_tokens` endpoint, which counts a Message's tokens without creating it, accepts `cache_control` too. Ingrid can drop her loop and keep the field in the body when she counts.